Jonas built a video conversion server using the Model Context Protocol (MCP). Two things bother him. People have to type long, exact file paths before anything works, and he would rather the server touch only the project folders a user intends, not the whole drive.

Roots are the MCP feature for both concerns. Roots grant an MCP server access to specific directories. They provide security boundaries around those directories and support user-friendly file discovery, so file access is handled safely. For Jonas, that means a user's footage folder can be granted as a root, and the server then discovers files within that directory. The Claude Academy course "Model Context Protocol: Advanced topics" teaches how to use roots, alongside sampling and notifications, and includes an interactive walkthrough of the roots flow.